**Value types to expect when parsing a Claude Tag Bundle credential**

Code that parses a retrieved Claude Tag Bundle credential meets several JSON value types in Anthropic's example. The string arrays `["api.example.com"]` and `["/api/v1/"]` belong to `allowed_hosts` and `path_prefixes`. The boolean `false` belongs to `read_only`, and `null` is the value of `last_used_at`. A timestamp, `"2026-12-09T18:00:00Z"`, fills both `created_at` and `updated_at`. All of these come from the sample response of the Claude API's beta Get Bundle Credential endpoint.